`StreamIdleTimeout` is the Anthropic C# SDK option that controls how long a Claude API stream can go without data once it has started. The default limit is 5 minutes, after which the stream fails. Set the option on the client, or set it in `WithOptions`, the method that temporarily applies a modified configuration. Assigning `Timeout.InfiniteTimeSpan` removes the limit.